**Seed tally and positions from a tray photo**

*Lab automation dev. I want Claude Opus 5.6 to report how many seeds are on a tray, several hundred of them, plus where each one sits. Can those numbers go straight into my dataset?*

Treat both outputs as estimates. Claude Opus 5.6, like other Claude models, gives approximate counts of objects in an image, and the count might not be precisely accurate. Large numbers of small objects, which describes your tray, are the case where this is especially true.

Positions carry a similar caveat: coordinate and localization outputs are approximate and should be verified before you rely on them. If your dataset demands perfect precision, don't use Claude for the task without human oversight.